**No record of the old CA means no revocation**

Leave every certificate authority (CA) on a Claude Enterprise MCP tunnel in place and contact your Anthropic account team when an old CA may still be served and you never recorded its fingerprint. That risk arises if a once-connected install prints an empty result or a fingerprint absent from **Certificates**. It also arises after a lost CA or a failed or incomplete replacement, while any proxy, even on an added host, might present the old certificate. With a record, add it to your in-use list. Research preview tunnels follow this from release 3.0.0, in the step "Add an old CA that is still served".